Worktree cleanup on exit in Claude Code depends on the session and on the state of the checkout. When you leave an unnamed worktree session, Claude Code can remove a worktree that it created with git, provided `git status` is clean and there are no new commits. If either condition isn't met, it asks you first. It also asks first whenever the session was given a name with `-n` or `/rename`.